**Choosing a user profile under Linked billing: a decision guide**

Linked billing, a beta feature of Claude Platform OAuth apps on the Claude API, lets your back end bill requests to a customer's Claude organization. The customer approves your app, which creates a connection between their organization and one of your user profiles. These questions settle which profile to link and which ID each request carries.

**Do you already keep a user profile for every person who uses your product?** Several of those people may work for the same customer, yet an organization can be linked by only one profile. Anthropic's recommendation is to create one additional profile that stands for the customer's organization and to link that profile.

**Does your organization resell API access?** If it does, include `"access_type": "passthrough"` when you create the customer's profile. A profile created with no `access_type` is an `application` profile.

**Who pays for this request?**

| Payer | Profile ID to send |
| --- | --- |
| The customer | The ID of the customer's organization profile, the one that you linked |
| You | The person's own profile ID can stay in use |

**Should Anthropic know which person sent a customer-paid request?** Such a request carries the organization's profile ID, which several people share. Name the individual by putting an opaque ID in `metadata.user_id`. A name, an email address, or a phone number must never go in that field.

As an example, take a product with three users who all work at one company. It ends up with four profiles: three personal ones and one for the company. Only the fourth is linked, and it is the one named on every request that the company pays for.